A Claude artifact (an output such as a design, deck or doc) can be changed in three ways, which mix freely. The user can edit it directly, leave a comment for Claude on the exact element, slide or passage to change, or ask in the conversation, where Claude takes the next pass and shows every change. Direct editing and commenting are part of the design, deck and doc experiences on paid plans and happen on desktop or web. In a doc, @-mentioning Claude in a comment gets a reply explaining what it changed and why.